The warning that an environment blocks MCP servers can appear in the Claude Console while you create a session that uses an MCP tunnel. MCP tunnels, in research preview on Claude Platform, connect Claude to a private MCP server. The point to watch for this warning is after adding the tunneled server under **MCP servers** and selecting an environment, and before clicking **Create session** to finish.